**Do spending caps go on sessions only, or on deployments too? And is the amount in dollars?**

Put a `budget` on both: every session and every deployment in Claude Managed Agents (beta). C# and Go name the field `Budget`. Size the cap to what you expect one run to cost.

The amount is in cents, not dollars. A value of "500" means $5, so for a run you expect to cost around $12 you would enter "1200". Entering "12" would cap it at twelve cents.

Pair the cap with a webhook alert that fires when a session reaches its budget, so you learn when a run hits the limit.